**Table columns in the tres-recon-gaps dashboard**

The tres-recon-gaps dashboard, from the TRES Finance plugin for Claude Code, places an 8-column table inside each asset group. In order, the headers are Wallet, Platform, Fiat gap (USD), Token gap, On-chain bal., Calculated bal., Pending txs and Actions. The table has a minimum width of 900px, which allows horizontal scroll on narrow viewports.